Halfway through pulling about 87 GB of public sequencing reads, a cancer biologist's laptop lost its connection. She wonders whether she has to start the whole transfer over or sort out by hand which files arrived.

She needs to do neither. The `sra_geo_fetch.py download` command in the nextflow-development skill of Anthropic's bio-research plugin, which fetches a GEO study's FASTQ files from ENA, automatically skips files that already exist. An interrupted download is therefore resumed by re-running the same command. If her original call was this one, she simply enters it again:

```bash
python scripts/sra_geo_fetch.py download GSE110004 -o ./fastq \
    --subset "RNA-Seq:PAIRED" --parallel 6
```

Files already present in `./fastq` are passed over, and the script fetches the ones still missing.